**Q: Which schema restrictions actually loosened on Claude Sonnet 5.6 compared with the 5.5 models, and which are still there? I want to know before redesigning a 90-tool agent.**

The complexity limits for structured outputs and strict tool use are what went up. Claude 5.5 and earlier models allow 20 strict tools (tools marked `strict: true`) in a request, while Claude Sonnet 5.6 allows 256, so all 90 fit under the cap. The limits on optional parameters and on union-type parameters don't apply to Claude Sonnet 5.6 at all.

The other JSON Schema limitations remain. Strict tool use supports only a subset of JSON Schema, and most keywords outside JSON Schema return a 400 error on this model. Set `strict: true` only on tools that need it; the MCP, computer use and browser use toolsets don't accept it.